Puzzled, the author of a language school's lesson-planning plugin rechecks its skills and commands: none of them pre-approves a tool, yet the version is classed `privileged`. The cause is a leftover Markdown template whose frontmatter names tools under `allowed-tools`.

`reach` is the Plugins API's one-value summary of how far a plugin version extends (Claude Enterprise only). For a version that is not `remote`, any Markdown file with frontmatter that pre-approves tools makes it `privileged`, whether the file is a skill, a command, or something else.

Two kinds of `allowed-tools` value are exempt: an empty one, and one that lists one or more of `AskUserQuestion`, `TodoWrite`, and `ToolSearch` and nothing more. Adding any other tool beside those three makes the value count. Emptying the template's value, or trimming it to those tools, removes this condition from the next version, though other privileged conditions can still apply.